An expired certificate authority (CA) certificate keeps its place on an MCP tunnel in Claude Enterprise until it is revoked. A tunnel with one valid CA and one expired but unrevoked CA is therefore full. The symptom is either a failed setup or the claude.ai message "Limit of 2 certificates reached", both of which point to the maximum of 2 CAs on a tunnel.